**Breezy HR MCP's stated benefit for hiring teams**

Breezy HR MCP, a plugin that connects Claude to Breezy Hire, takes a conversational approach: users complete tasks by using natural language. According to the plugin's Claude marketplace listing, "This conversational approach streamlines and simplifies recruiting functions across your hiring team." The benefit is the listing's own claim, and it is framed at the level of the hiring team.